Managed Agents, on Claude Platform, supports search results under tighter rules than the Messages API. A `search_result` block (developer content with a source and a title) is accepted only inside a tool result, whereas the Messages API also takes it directly in a user message. Set `citations.enabled` to `true` in each block. Even then, `agent.message` events don't include citations.

```json
{
  "type": "search_result",
  "source": "kb://article-1234",
  "title": "Release Checklist",
  "content": [{"type": "text", "text": "Tag the build before deploying."}],
  "citations": {"enabled": true}
}
```